**Authentication for the service account workspace member endpoints**

The service account workspace member endpoints in the Claude API beta, found under `/v1/organizations/workspaces/{workspace_id}/service_accounts`, require an OAuth access token with the `org:admin` scope. There are two ways to get one. The first is this command:

```
ant auth login --scope org:admin
```

The second is a workload identity federation (WIF) rule. Admin API keys are not accepted on these endpoints.